A developer testing a store's assistant asks it to plan a home recording corner on a tight budget. Only one microphone turns up, and it costs more than that step's share. She also wants to know when the assistant may call a step filled or empty.

The `planning-goals` skill in Anthropic's commerce-agents shopping agent answers both points. A step counts as covered only once a search in the current conversation returned its item. The agent's empty-result and stated-constraint rules apply step by step. A sole match that exceeds the step's share of the budget stays on that step, marked over budget, so the microphone remains visible with its flag. A step is reported as a gap only after a search broad enough to have found its item, so one narrow query is not enough.